Claude Cowork runs in the Claude desktop app and reverses the pattern of chat. A chat user brings work to Claude, while a Claude Cowork user brings Claude to the work. That means pointing it at a folder on the computer, connecting it to apps already in use, and telling it what should be done. Austin Lau of Anthropic sums it up this way: "you describe an outcome, step away, and come back to finished work."